**Global instructions feel too blunt. Alternatives?**

Claude offers three more flexible ways to hold standing instructions than global instructions, which you write and which appear in every chat:

1. **A folder with files that Claude can reference.** This can be a Claude project, a connected third-party cloud drive, or a folder on your computer. Choose it for context you want Claude to access selectively.
2. **A skill.** A skill is a set of standing instructions for one kind of job, which you trigger when it helps.
3. **Claude's memory.** With memory turned on, Claude takes notes on important things you share and includes those notes in its context.

They differ in timing. Memory notes are in every chat, a skill loads when triggered, and a file is read when the task needs it, except in a Claude project, where Claude can read all files in every chat.